**Reference glossary: configuration names introduced in Claude Code 2.1.331**

Each entry gives a name that Claude Code 2.1.331 added, where it belongs, what it does and the limit or condition that accompanies it.

**`oidc.groups_jsonpath`** is a setting of the Claude apps gateway. It reads groups from the matching entries of a list of objects. The expression is written in JSONPath, the JSON query language of RFC 9535, and only a small subset of that language is supported.

**`CLAUDE_CODE_DISABLE_RESPONSE_COMPRESSION`** is an environment variable meant for use behind a proxy that cuts compressed model responses off. It asks for those responses uncompressed. According to the changelog, it is "not advised yet for self-hosted runners or Remote Control".

**`gen_ai.usage.*`**, **`gen_ai.response.model`** and **`gen_ai.operation.name`** are attributes added to trace spans, the records that tracing keeps for individual operations. The spans that carry them are named `claude_code.llm_request`. One attribute in the usage family needs care when it is read: `gen_ai.usage.input_tokens` includes prompt cache tokens.

**`optionalDependencies`** is a field in plugin manifests, the files that describe plugins. The plugins it lists are installed with the plugin that lists them, yet each can be disabled or uninstalled independently. A related improvement in the same version affects the plugin auto-update notice, which now names the plugins it newly installs as dependencies apart from the ones it updated.

The four entries live in different places: gateway configuration, the environment, trace output and plugin manifests respectively.